**Catching slow drift in a monitored metric**

A metric can creep upward without any single reading landing three standard deviations (3σ) above its mean. To notice that, the detection script in Claude Academy's AI-native SDLC playbook looks for two patterns: eight consecutive readings above the mean, or four of the last five above 1σ. Either one is treated as a 2σ event, the tier that starts Claude with read-only access for diagnosis. These patterns are the Western Electric rules, from a quality control handbook of 1956, and the playbook's example `bands.yaml` tier config selects them with this line:

```yaml
rules: western_electric
```